`check_jti` is a read-only Boolean on the `anthropic_federation_issuer` data source of the Anthropic Terraform provider. It shows whether the jwt-bearer exchange enforces JTI single-use, a form of replay protection, for tokens from that issuer. The setting reaches only assertions that carry a `jti` (JWT ID) claim. Tokens that have no `jti` are accepted without single-use enforcement.

```hcl
output "check_jti" {
  value = data.anthropic_federation_issuer.example.check_jti
}
```